**Anthropic support bumped a limit for us. What happens to the member's open request?**

*Claude Enterprise here. I want to know what our sync job will see afterwards.*

It can show up as `approved`. The Spend Limits API uses that status for a spend limit increase request resolved with approval, and three different events lead there:

1. An admin approved the request explicitly.
2. Another admin action raised the member's spend limit.
3. Anthropic support raised a spend limit on the organization's behalf.

Your sync job therefore shouldn't read `approved` as proof that someone called the approve endpoint. It also has to accept `spend_summary` being `null`, which is the case on every approved request. `approved` is terminal, so the status won't change again.